**Undoing an experiment in Claude Code**

You can let Claude attempt an ambitious approach and back out if it fails, because a local terminal session of Claude Code can return the code, the conversation, or the two together to an earlier prompt. Restoration has limits. Only edits that Claude made through its own file tools in the main conversation are checkpointed, so changes that came solely from a Bash command stay as they are, and you should keep using git. This rollback lives in the rewind menu: type `/rewind`, or tap `Esc` twice while the prompt is empty.